**I figured a quick Canva mockup of my newsletter email would be fine as long as it's just a preview, not the final thing. Is that right for canva-creator?**

No. The canva-creator skill in Anthropic's small-business plugin keeps emails text-only, and it forbids Claude from generating any Canva design for an email row of the content calendar. Generating even one breaks the rule. The ban explicitly covers softer versions, such as offering an email template "just to give you a visual reference" or asking whether the owner wants to preview a template that might work. The skill gives two reasons. Canva's email-template autofill produces placeholder graphics, meaning stock landscapes and blank rectangles, in service-grid tiles. Variation thumbnails also fail to render in chat.